"Build a production-ready agent with Claude Managed Agents" is a session of Code with Claude. Its format is a hands-on build rather than a talk alone: participants deploy a production-ready agent from scratch using Claude Managed Agents. Once the agent is deployed, they debug it and monitor it live in the developer console. The session's page on claude.com offers a recording to watch.